**Q: MCP server won't start at all. Usual suspects?**

Common startup failures for a Model Context Protocol server launched by a stdio-based client, such as Claude Desktop, fall into three groups.

1. **Path issues:** an incorrect path to the server executable, missing required files, or permission problems. Try an absolute path for `command`, the config field that names the executable.
2. **Configuration errors:** invalid JSON syntax, missing required fields, or type mismatches in the client's config, which for Claude Desktop is `claude_desktop_config.json`.
3. **Environment problems:** missing environment variables, incorrect variable values, or permission restrictions.

For the third group, keep in mind that stdio servers inherit only a limited, platform-dependent subset of environment variables. An `env` key in the server's config entry supplies the others it needs.